**Reading a vault credential from Terraform**

A Terraform configuration that needs details about a credential kept in an Anthropic vault can look the credential up, with one limit: responses never include its sensitive fields. The lookup comes from the Anthropic Terraform provider, which is public beta pre-release software installed from the address `anthropics/anthropic`. The data source that performs the read is named `anthropic_beta_vault_credential`.

```hcl
data "anthropic_beta_vault_credential" "example" {
  credential_id = var.credential_id
  vault_id      = var.vault_id
}
```